**Splitting the reading from the steering**

Two problems threaten a long tuning effort on a Claude-powered app: transcript text accumulating in the main conversation, and held-out test content shaping the edits. One arrangement addresses both. The session steering the eval loop looks only at scores and never reads transcripts, while all reading is delegated to a new subagent that sees train data only. That subagent is the analyzer, launched singly each time with the Claude Code Task tool.